**A helper's record from two months ago is gone**

Gustavo, a consultant, returns to a client project after two months away. He remembers that a Claude Code helper investigated a slow database query, and he looks for its record on disk. The file is no longer there.

The helper was a subagent, an assistant that works in its own context window, and its transcript was stored as `agent-{agentId}.jsonl` in `~/.claude/projects/{project}/{sessionId}/subagents/`. Claude Code cleans these up automatically: it deletes subagent transcripts after the `cleanupPeriodDays` retention period, which is 30 days by default, following its retention sweep rules. With the default in place, a two-month-old transcript is past that period.

For projects with long gaps, `cleanupPeriodDays` is the value Gustavo should check, because it determines how long subagent transcripts stay before deletion.